**Hooking up a GitHub MCP server through the MCP connector. Anything to watch for if I defer its tools?**

Yes: include the tool search tool in the same request. Deferring the server's toolset takes this setting on the Claude API's MCP connector:

```text
default_config: {defer_loading: true}
```

Deferred definitions stay out of the input until they are needed. Anthropic tried this with a public GitHub MCP server on an earlier model, and the run cost dropped while accuracy stayed the same. The trap showed up in runs where the toolset was deferred but the request had no tool search tool. In those runs, none called the server's tools. So treat the setting and the tool search tool as a pair.